**Q: I figured every disagreement in an MCP group has to be fought out internally before anyone bothers the Core Maintainers. True?**

Only for some disputes. In Model Context Protocol (MCP) groups, technical and design disagreements within the group's scope are resolved inside the group first. A working group uses its decision steps, starting with lazy consensus and then a formal vote, and an interest group's Facilitator seeks rough consensus.

Other kinds should be escalated directly to Core Maintainers:

- scope disputes, over whether a topic falls within the charter
- authority disputes, over whether the group may decide a matter
- cross-group conflicts
- Code of Conduct or behavioral concerns
- membership or participation disputes